# Questions and answers about the math-proof siege skill

**What is it?**
Siege is a Claude Code skill in the math-proof plugin, found in Anthropic's claude-plugins-official repository on GitHub. It takes one hard mathematics problem and works on it in rounds, with a judge writing questions, independent workers answering, and a ledger recording what is proved, refuted and open.

**How long does it go on?**
It stops when the judge concludes or the rounds run out, and the setting MAX_ROUNDS caps their number. The skill's description says a run takes hours and dozens of worker runs.

**Does the Claude session solve the problem?**
No. The session is the orchestrator, which does not do or judge the mathematics. Every judging step goes to a fresh `math-proof-judge` subagent. Every query, meaning one of the judge's self-contained questions, goes to a fresh `math-proof-worker` or `math-proof-worker-deep` subagent, and the round number fixes which type.

**How much does a worker see?**
Only its own query and the problem statement are given to it. Before the escalation round, ESC_ROUND, a round has at most WAVE queries.

**Is the target fixed?**
The goal, one of the ledger's claims, is set in round 1, but the judge may replace it later. A proved goal can be raised to a more significant statement and is then kept as the fallback result, which the judge goes back to if two waves make no progress toward the raised goal.

**Which tools are involved?**
The frontmatter sets `disable-model-invocation: true` and disallows WebSearch, WebFetch and AskUserQuestion. It allows Read, Write, Edit, Glob, Grep and Agent, Bash calls to `scripts/ledger.py` via `python3` or `python`, and the commands `mkdir`, `cp`, `mv`, `cat`, `test`, `ls`, `wc`, `cmp`, `grep`, `printf` and `echo`.